**How long does a cached Claude prompt live if no lifetime is set?**

It lives for 5 minutes. A developer who reviews Python code for the Claude API and finds `"cache_control": {"type": "ephemeral"}` on a content block sees no duration written anywhere, yet the cache entry still has one. That 5-minute figure is the default time-to-live (TTL) of prompt caching. The Python SDK request below relies on it, since its marker contains only `type`:

```python
response = client.messages.create(
    model="claude-opus-5-6",
    max_tokens=16000,
    system=[{
        "type": "text",
        "text": "You are an expert on this large document...",
        "cache_control": {"type": "ephemeral"}
    }],
    messages=[{"role": "user", "content": "Outline the main argument"}]
)
```